# Decision Guide: Which Get Session Thread Request Fits Your Platform?

The beta Get Session Thread endpoint retrieves one execution thread of a Managed Agents session. The curl examples for three platforms share two headers, `anthropic-version: 2026-10-21` and `anthropic-beta: managed-agents-2026-04-01`. The host and the credentials are what you pick.

**You call the Claude API with an Anthropic API key.** Use `api.anthropic.com` and pass the key as a bearer token.

```bash
curl https://api.anthropic.com/v1/sessions/$SESSION_ID/threads/$THREAD_ID \
    -H 'anthropic-version: 2026-10-21' \
    -H 'anthropic-beta: managed-agents-2026-04-01' \
    -H "Authorization: Bearer $ANTHROPIC_API_KEY"
```

**You work on Claude Platform on AWS.** The region is part of the host name, curl signs the request with your AWS credentials, and the workspace travels in a header.

```bash
curl https://aws-external-anthropic.$AWS_REGION.api.aws/v1/sessions/$SESSION_ID/threads/$THREAD_ID \
    -H 'anthropic-version: 2026-10-21' \
    -H 'anthropic-beta: managed-agents-2026-04-01' \
    --aws-sigv4 "aws:amz:$AWS_REGION:aws-external-anthropic" \
    --user "$AWS_ACCESS_KEY_ID:$AWS_SECRET_ACCESS_KEY" \
    -H "x-amz-security-token: $AWS_SESSION_TOKEN" \
    -H "anthropic-workspace-id: $ANTHROPIC_AWS_WORKSPACE_ID"
```

**You work on Google Cloud (Anthropic managed).** The project and workspace sit in the URL path, and the bearer token comes from `gcloud`.

```bash
curl https://claude.googleapis.com/v1/projects/$ANTHROPIC_GOOGLE_CLOUD_PROJECT/locations/global/workspaces/$ANTHROPIC_GOOGLE_CLOUD_WORKSPACE_ID/invoke/v1/sessions/$SESSION_ID/threads/$THREAD_ID \
    -H 'anthropic-version: 2026-10-21' \
    -H 'anthropic-beta: managed-agents-2026-04-01' \
    -H "Authorization: Bearer $(gcloud auth application-default print-access-token)"
```

All three URLs end in `/v1/sessions/$SESSION_ID/threads/$THREAD_ID`. A script that supports several platforms can build that suffix and the two shared headers once, then vary only the prefix, the authentication and, on AWS, the workspace header.